Parcel lockers never close, but the help desk behind one city's locker network goes home at six. Most messages ask where a pickup code went, December buries the team, and damaged-parcel claims wait behind the easy questions.

All three symptoms match indicators in Anthropic's customer support agent guide for automating portions of support with an LLM such as Claude:

- High volume of repetitive queries: Claude handles many similar questions efficiently, which frees human agents for more complex issues.
- 24/7 availability: Claude can provide support at all hours without fatigue, whereas continuous human staffing can be costly and challenging.
- Rapid scaling during peak periods: Claude can handle sudden increases in query volume without hiring and training additional staff.

The network's developer can propose a Claude chatbot for the pickup code questions, the overnight hours and the December surge, leaving damage claims with people.